**Two keyboard changes in Claude Code on September 1, 2026**

Pressing Ctrl+E on a Bash or PowerShell permission prompt no longer explained the command after Claude Code 2.1.257 removed that feature. The plain left and right arrows also lost a job in that version. Moving among recent side questions and returning to the live answer now took `Shift+←` and `Shift+→`, or the bracket keys `[` and `]`, when browsing the history of `/btw`.